**Q: When a control fails, does the finance plugin's sox-testing skill just mark it pass or fail? I figured there was no severity grading.**

It does grade severity. Pass/Fail appears in the workpaper's test results table, but step 6 of the workflow, called Document Control Assessment, goes further. There the sox-testing skill in Anthropic's knowledge-work-plugins finance plugin tells Claude to classify any identified control deficiencies into three categories: Deficiency, Significant Deficiency and Material Weakness. A Significant Deficiency is defined as less severe than a Material Weakness. These assessments should be reviewed by qualified financial professionals before they go into audit documentation, since the skill does not provide audit or legal advice.